**Q: First week on the onboarding team, so bear with me. A new customer failed our approved EFS criteria. Is that the end of it, and what am I supposed to write down?**

It isn't the end yet. Enterprise Frontier Safeguards (EFS) isn't available to every customer of a platform, so you establish eligibility during onboarding. If Anthropic approved your platform's criteria in writing, you apply them first, as you did. Record three things: the criteria, the date, and the result.

Because this customer didn't meet the criteria, your next step is to check Anthropic's eligibility list as well. If they turn out not to be eligible, serve them as a customer without EFS, using an unmarked user profile and the workspace without EFS.